Caller authentication is a job that the Claude Enterprise MCP tunnel leaves to the servers behind it. The tunnel brings requests from claude.ai to private Model Context Protocol (MCP) servers without checking who the caller is, so each of those servers should require OAuth. Some organizations also keep their OAuth authorization server private. For them, OAuth sign-in can be configured to pass through the tunnel as well.